A fetched skill file that matches its advertised hash shows one thing: the Model Context Protocol (MCP) server's listing agrees with what it delivered. Since that server authors both the listing and the body, and nothing is signed, a match says nothing about whether the content deserves trust, not even at the moment a user approved it. A malicious server passes the check, and so does an intermediary that alters both parts at once. For these reasons SEP-2640, the Final MCP Skills Extension created 2026-04-23, states that digests are not a security boundary.